A shared commercial kitchen sublets cooking stations to caterers. Its developer keeps the wish list for Claude's sublease summaries as one long paragraph inside a Python string, and every edit risks breaking a sentence.

A tidier pattern for legal summarization with Claude is a Python list named `details_to_extract`. Each string names one category, followed by its sub-items in parentheses:

```python
details_to_extract = [
    "Parties involved (sublessor, sublessee, and original lessor)",
    "Term and rent (start date, end date, monthly rent, and security deposit)",
    "Responsibilities (utilities, maintenance, and repairs)",
]
```

The category says which topic the summary should cover, and the parentheses spell out the exact points wanted under it. This specificity matters because a sublease agreement has no single correct summary, and Claude can struggle to choose details without clear direction. Adding a category for the kitchen's agreements now means adding one line.